**Q: My coordinator in a Claude Managed Agents multiagent session spent ten turns working out requirements with me, then handed a piece to a subagent that acted like it had heard none of it. Aren't they all in the same session?**

They are in one session, but each agent runs in its own thread, a context-isolated event stream. In Managed Agents (beta), threads share the filesystem. They do not share conversation history or tools, so your ten turns stayed in the coordinator's thread and the subagent never saw them.

Two channels carry information across. The coordinator can state what the subagent needs in the delegated message, or it can write the material to disk, where the subagent can read it. A subagent's tools come from its own agent config, so don't assume it has the coordinator's.